Printing every row of every table in a PDF means walking through the pages, asking each page for its tables with `page.extract_tables()`, and looping over the rows of each one. Text with layout comes from `page.extract_text()` on the same page objects. Both methods belong to pdfplumber, as used in the `pdf` skill of the research-agent demo in anthropics/claude-agent-sdk-demos.

```python
import pdfplumber

with pdfplumber.open("document.pdf") as pdf:
    for i, page in enumerate(pdf.pages):
        text = page.extract_text()
        tables = page.extract_tables()
        for j, table in enumerate(tables):
            print(f"Table {j+1} on page {i+1}:")
            for row in table:
                print(row)
```